Resumable Messages is a beta feature of the Claude API that you can enable when a request can reach the server's time limit. It changes how such a request finishes: with the feature enabled, a request that reaches the limit ends in a 200 response carrying `stop_reason: "server_timeout"` instead of a `timeout_error`.